**"Take the risk register first"**

"Take the risk register first" is the first of three lessons that Anthropic Deputy CISO Jason Clinton draws from the agents run by Anthropic's Governance, Risk, and Compliance (GRC) teams. A risk register is the record in which an organization documents its risks. Clinton's point, made in his CISO guide to agentic AI, is that a register reviewed quarterly can't govern systems that change faster than the risk governance process can document new risks. He recommends finding a way to automate it, possibly by integrating an agent with the security review process.